**Q: If PR Steward fixes my failing checks, will it go ahead and merge the pull request too?**

No. PR Steward, a beta agent in Anthropic's Claude Ship, is designed not to approve or merge pull requests. Its job is to keep a pull request green. It steps in when CI (continuous integration) checks fail, when merge conflicts appear, and when review feedback arrives. That feedback can come from Code Review, which is Claude Ship's own reviewing component, from other review tools, or from members of the team. The approval decision in Claude Ship belongs to a separate step, where the Claude Approvals agent applies the policy a team has written.